**Q: I've been assuming that Zoom's `phone:read:admin` is a superset of `phone:read`, at least in terms of listed APIs. Correct?**

That's correct for the lists in the Classic OAuth Scopes reference of the Zoom plugin in Anthropic's knowledge-work-plugins repository. All 30 APIs associated with `phone:read` ("View your phone information") also appear under `phone:read:admin` ("View all users' phone information"). Get user's call logs, Download a phone recording and Get SMS by message ID are three that sit in both lists. The admin scope then adds many account-level read APIs, such as Get account's call logs, List phone users and List call queues.